Ines, who builds scheduling software for a climbing gym chain, ran her release script and got a closing line with a word she hadn't seen in the walkthrough. The script is the Python program from the async tools tutorial for Claude Managed Agents (beta), and it normally finishes with `Session idle: end_turn`.

The word after the colon is the stop reason, which says why the session went idle:

```python
case "session.status_idle":
    if event.stop_reason.type != "requires_action":
        print(f"Session idle: {event.stop_reason.type}")
        break
```

Anything other than `end_turn` means the session went idle for a different reason, and Anthropic's explanation of how a thread goes idle after a stop is where Ines should look it up. One value can be ruled out: the line never reads `requires_action`. That reason means a call is waiting on the client, such as `deploy` awaiting its result, so the turn isn't over and the loop continues reading the stream.